**Our support bot answers from a few hundred internal help articles. Users keep asking "where did that come from?" What does Claude Platform offer here?**

Use search result content blocks, which are blocks with `"type": "search_result"`. They exist for RAG (Retrieval-Augmented Generation) applications, where you retrieve your own documents and need Claude to attribute its answers to them. You wrap each retrieved article in a block, give it a `source` and a `title`, and turn citations on, since they are off by default. A supported model such as `claude-opus-5` then cites your articles the same way it cites web search results. Every citation carries the source and title that you supplied, so your bot can show users which article a statement came from.